A research director is deciding how to review a modeling deliverable before it arrives. He wants to know what file he will receive and what parts it should contain, so that he can spot anything missing.

If the work comes from Task 2 (Financial Modeling) of the initiating-coverage skill, part of the equity-research plugin in Anthropic's anthropics/financial-services repository, the output is an Excel financial model in .xlsx format. The skill names six essential tabs:

1. Revenue Model
2. Income Statement
3. Cash Flow Statement
4. Balance Sheet
5. Scenarios
6. DCF Inputs

These tabs serve the task's stated purpose, which is a comprehensive model with projections and scenarios built on historical financials. The director can open the workbook and compare its tabs with the list. A file with no Scenarios tab or no DCF Inputs tab falls short of what the skill specifies.